The `call-list` skill in Anthropic's Small Business plugin gives Claude three approval gates while it prepares an owner's daily calls. Emails are never sent automatically; drafts are presented for owner approval only. Calendar blocks are never created without owner confirmation, and the proposed list is shown first. Deal stages in HubSpot, the CRM the skill draws its leads from, are never updated automatically.